To find text in a Claude Code session's transcript, enter transcript mode with `Ctrl+O`, press `/` to search, and then move among the results with `n`/`N`. These three steps became possible in release 2.1.83 of Claude Code, the terminal coding tool from Anthropic. The changelog entry for that version calls the feature transcript search.